Called into a meeting midway through setup, the developer of an aquarium exhibit-label writer came back an hour later to an expired connection test in the Claude Console. He expects to retype everything, including URLs he was never sure about.

The **Connect workload** wizard for Workload Identity Federation checks a setup twice. The first check, **Verify issuer**, is an optional dry run before anything is created. It confirms that Anthropic can fetch and parse the JWKS, the provider's public signing keys, from the URLs entered, which catches reachability and configuration mistakes early.

The second check comes after the wizard creates the issuer, service account, and federation rule. It listens for 15 minutes for a successful token exchange that you trigger from your workload. His resources persisted when the window elapsed, so he can rerun the test from the federation rule's detail page.